The `anthropic_workspaces` data source documentation, part of the Anthropic Terraform provider, points to the CMEK integration guide for the key configuration that a customer-managed encryption key (CMEK) requires. That configuration includes a separate value used during key validation, unless the organization is on Claude Platform on AWS. On that platform no separate validation value exists. The organization's own key is instead validated against the Workspace's own `compartment_id`, the identifier of its encryption compartment, when the key is attached. If the key policy uses the compartment condition, that value has to be added to the policy before attaching the key.